`QMetaObject::invokeMethod` with `Qt::QueuedConnection` is how the Linux Qt example in the partner-built Zoom plugin (anthropics/knowledge-work-plugins) gets a video frame onto the screen. The Zoom Video SDK frame callback does not call the widget's `updateFrame` directly. It wraps that call in a lambda capturing `this` and `frame` and passes it to `invokeMethod`, so the widget is updated on the Qt main thread and the UI change is thread-safe through Qt's event system.

```cpp
QMetaObject::invokeMethod(m_videoWidget, [this, frame]() {
    m_videoWidget->updateFrame(frame);
}, Qt::QueuedConnection);
```